Scheduled tasks in Claude Cowork, available on paid plans, have the same capabilities as regular Cowork tasks. They can use connected tools, skills, and installed plugins, which lets a run search Slack, query files, do web research, and generate reports with the connectors and plugins you have set up in Cowork. One limit applies: a scheduled task can't use your linked accounts in Personal Finance.